A portfolio manager reviews an intern's valuation of a mid-sized regional retailer and sees that it assumes cash will grow 4.5% a year forever. That feels high to him, and he wants a yardstick.

The assumption is the terminal growth rate, the pace at which cash flow grows after the forecast ends. Anthropic's dcf-model skill, found in the model-builder plugin of the anthropics/financial-services GitHub repository, gives Claude three ranges for it:

- Conservative: 2.0-2.5% (GDP growth rate)
- Moderate: 2.5-3.5%
- Aggressive: 3.5-5.0%, only for market leaders

The skill also sets a ceiling: the rate should not exceed the risk-free rate or long-term GDP growth. It takes the risk-free rate to be the current 10-year Treasury yield. The intern's 4.5% falls in the aggressive band, so it would fit only a market leader, and it still has to be checked against that ceiling.